**New to Claude Managed Agents here. What's the difference between "inline" and "predefined" agents in the multiagent settings?**

The difference is whether the agent is saved. An inline agent is not saved: it gets defined on the spot, either when the agent spawns a session thread or inside a workflow run's plan. A predefined agent is a saved agent that can be spawned as a session thread or used by a run's plan.

In the session object from the beta Create Session call (`POST /v1/sessions`), a `multiagent_20261001` configuration shows both under enabled `subagents` or `workflows`. There, `inline_agents` says whether inline definitions are allowed, and `predefined_agents` gives full `agent` definitions with `id`, `name`, `description`, `execution_identity`, `mcp_servers`, `model`, `skills`, `system`, `tools` and `version`.